Someone building a Claude Cowork plugin that needs an agent, hooks and tool-agnostic connectors together has a template to follow. Anthropic's knowledge-work-plugins repository provides one in the create-cowork-plugin skill, which belongs to the cowork-plugin-management plugin. That skill's `example-plugins.md` reference presents three plugin structures at different complexity levels. The most complete one adds `agents/ticket-analyzer.md` (an agent), `hooks/hooks.json` (hooks) and `CONNECTORS.md` (a list of tool categories) to its skills, and ships an `.mcp.json` declaring MCP servers. This full-featured template is named `engineering-workflow`.